# Retrieving a Plugin Version in the Claude API

The Plugins API is a group of organization endpoints in the Claude API. One of them, Get Plugin Version, fetches the record for a single version of a Plugin:

```
GET /v1/organizations/plugins/{plugin_id}/versions/{version}
```

A successful call returns a `PluginVersion` object.

## Naming the version

Two path parameters identify what to fetch. The first, `plugin_id`, is the Plugin's ID and begins with `plugin_`. The second, `version`, takes one of two forms. A Plugin Version ID, which begins with `pluginver_`, selects that exact version. The literal word `latest` selects the Plugin's newest version, so the caller does not need to know its ID in advance.

## What comes back

In the example 200 response, `type` is `"plugin_version"`. The version's own identifier appears in `id` (such as `pluginver_01KaZmQpRsTuVwXyZ2b4c6d8`), and the Plugin it belongs to appears in `plugin_id`. Descriptive text arrives in `display_name`, `description` and `release_notes`. The example gives `manifest_version` as `"1.2.0"` and `reach` as `"contained"`. The remaining fields are `components`, `content_scan`, `created_at` and `created_by`.

## Who can use it

Only Claude Enterprise organizations have access to the Plugins API, and that restriction covers Get Plugin Version. Claude Platform (Claude Console) organizations cannot use it. Organizations with HIPAA readiness enabled are excluded as well.